A fitness app's agent starts a file watcher with a trailing `&` so that uploaded workout logs get converted. After the developer interrupts the agent, conversions continue. After a quiet lunch break, they have stopped.

Both observations match a Claude Managed Agents cloud environment with async tools (beta, header `managed-agents-2026-04-01`), where scripts make the agent's tool calls. A process that a `bash` call leaves in the background can outlive the call's timeout or an interrupt. It doesn't keep the thread `running`, so the thread's status tells you nothing about the watcher.

It also isn't permanent: it can stop once the sandbox gets no calls for a few minutes, even while a script is open. Have a script check that the watcher is alive before depending on it, or convert the logs inside ordinary calls.